**Q: Length limits in `k12-lesson-plan-creation` documents?**

The brevity rules in the skill's output contract (Anthropic's repository anthropics/k12-teacher-skills) are hard requirements for every document. A paragraph is at most 3 sentences, and anything longer is split, listed, or set side by side as parallel items. Bullets are fragments holding one idea each, about 15 words or fewer, and they never chain clauses with semicolons. Any part of a document that runs past about half a page of continuous prose must be restructured. Headings use sentence case. Each instruction lives in exactly one place: a phase's opening line sets up, what follows carries the content, and neither repeats the other.